Admin API keys in a Claude government organization are not revoked when a user is deactivated. The **Deactivate** action on the **Users** page of the organization admin portal signs the account out everywhere, refuses sign-in to it and releases its seat, but it leaves keys alone. Any admin API key that the deactivated user could have seen keeps working until an administrator revokes it.